Analytics > Claude Code is where Claude Enterprise admins view usage analytics for Claude Code. An admin navigates to Analytics and then to Claude Code in order to monitor and manage how Claude Code is used across the organization. Monitoring in Claude Enterprise is not confined to one product, since admins can watch usage across all surfaces, meaning both Claude.ai and Claude Code.